**Is it safe to pull a workspace folder during working hours?**

*I figured removing a workspace folder in the Enterprise Admin Console does nothing until people relaunch Claude Desktop, so I can do it whenever. True?*

That assumption is wrong. In a Claude Desktop 3P deployment managed from the console, removing a workspace folder begins to apply ahead of the relaunch, and so does making a folder read-only. Either change can interrupt sessions that are running at the time, so pick your moment with users' active work in mind.

Workspace folders aren't the only case. Some changes to the allowed and blocked plugin MCP servers also begin taking effect before the app relaunches.